`Create` on `client.Messages.Batches` is called with `await` and receives one `BatchCreateParams` object, which lists the requests for the Claude Message Batches API. In the Anthropic C# SDK the call returns a batch object. Two of its properties matter afterwards: `ProcessingStatus` drives the polling check, and `ID` is passed when retrieving the batch and when reading its results.

```csharp
var batch = await client.Messages.Batches.Create(new BatchCreateParams
{
    Requests =
    [
        new()
        {
            CustomID = "req-1",
            Params = new()
            {
                Model = "claude-opus-5-6",
                MaxTokens = 1024,
                Messages = [new UserMessageParam { Content = "Hello" }],
            },
        },
    ],
});
```